"Hibernate for winter" is the label on a function in a kayak-rental company's codebase. It silences the agent that drafts daily river-condition notes, and a reviewer spots that it calls the wrong thing:

```python
client.beta.deployments.archive(deployment.id)
```

The agent is driven by a scheduled deployment, a Claude Managed Agents beta feature that starts sessions on a cron schedule. Archiving one is terminal: the schedule ends and the deployment can no longer be modified, so nothing could be switched back on or edited in April. A seasonal break calls for pause, which can be reversed. The corrected Python is:

```python
client.beta.deployments.pause(deployment.id)    # November
client.beta.deployments.unpause(deployment.id)  # April
```

Archive belongs in the code path for a job that the company will never run again.